# Troubleshooting Claude Desktop on Windows after the October 2026 updates

**Every tool call is blocked (third-party deployments, v2.42304.0, 2026-10-15).** A `PreToolUse` hook is a command that runs before a tool call. This release made a failed one block the call on Windows computers without Git for Windows when the hook sets none of `shell`, `args`, or `onFailure`. Such hooks run in PowerShell there, and a command written for Bash can fail, so a hook matching every tool can block everything. Check plugins and Claude Code's managed settings (`managed-settings.json` or the Windows policy registry value), where other software may have added a hook. There are two fixes:

* Install Git for Windows in its default location, then quit and reopen Claude.
* Put the hook's program in `command` and its arguments in `args`. If a failed hook should still block the call, add `"onFailure": "block"`.

**A custom `ssh` script no longer runs in Code (v2.37337.1, 2026-10-13).** SSH on Windows was changed to use only an `ssh.exe` found on `PATH`. Wrappers named `ssh` with a `.bat`, `.cmd` or `.ps1` extension stopped being run.

**A certificate rule no longer matches Claude (v2.37337.1).** The Windows app and its installer began to be signed with a renewed certificate from the same publisher. Rules allowing Claude by publisher were unaffected. For a rule that pins the certificate itself, add the new certificate beside the old one.

**An exported `.reg` file will not import without administrator rights (third-party deployments, v2.37337.1).** The Setup window's export switched from user policy (`HKEY_CURRENT_USER`) to machine policy (`HKEY_LOCAL_MACHINE`), which needs those rights. To deploy the file as user policy, first replace `HKEY_LOCAL_MACHINE` with `HKEY_CURRENT_USER`.